`subagents.predefined_agents` is the list of agents that a Claude Managed Agents (beta) agent of type `multiagent_20261001` can call. When you migrate from `coordinator`, the entries go into this list unchanged, in the form they already have. The complete `multiagent` block travels in one agent update:

```json
{
  "multiagent": {
    "type": "multiagent_20261001",
    "subagents": {
      "type": "enabled",
      "predefined_agents": [
        { "type": "agent", "id": "agent_01J8XkN5uT3vHpLqRfWdY2" }
      ]
    }
  }
}
```

An agent that has an advisor needs `advisor` in this block as well, or the advisor is disabled. Amazon Bedrock doesn't accept this type.